Each term, a coding bootcamp's admin bot takes the list of new teaching assistants and invites them to the school's Claude Console organization, authenticating with an API key. The bot's author is preparing for a spring 2027 cohort and is checking whether the job still works as written.

A Claude Platform change on January 7, 2027 affects it directly. On that date, sensitive actions were blocked for API keys by default. From then on, an API key could no longer, by default, perform sensitive actions in a Claude Console organization, and inviting members was named as one such action.

For the bootcamp, this means the invite step cannot be assumed to succeed with a plain API key under default settings. Inviting members was given as an example, so the author should also review any other organization-changing steps that the bot performs with that key.